Dispatchers at a bike-share company want to type "which docks are nearly empty?" and have Claude check. The fleet system already offers its operations through a local Model Context Protocol (MCP) server, and the developer has begun redefining each one by hand as a Claude tool.

Two calls replace that work in the Anthropic TypeScript SDK. `mcpClient.listTools()` asks the server for its tools, and the beta helper `mcpTools(tools, mcpClient)` converts them to Claude API types. The result goes to `anthropic.beta.messages.toolRunner()`, the method that routes the model's inputs to the right tool and passes each result back.

```typescript
import { mcpTools } from "@anthropic-ai/sdk/helpers/beta/mcp";

const { tools } = await mcpClient.listTools();
const finalMessage = await anthropic.beta.messages.toolRunner({
  model: "claude-opus-5-6",
  max_tokens: 1024,
  messages: [{ role: "user", content: "Which docks are nearly empty?" }],
  tools: mcpTools(tools, mcpClient)
});
console.log(finalMessage.content);
```

`mcpClient` is an MCP `Client` that has already connected, and `anthropic` is `new Anthropic()`.